# How to Start the claude-for-msft-365-install Setup Wizard

These steps begin a direct cloud setup, in which the Claude Office add-in calls your own cloud rather than Anthropic's API.

**1. Install the plugin.** The admin tooling lives in Anthropic's anthropics/financial-services repository on GitHub.

```bash
claude plugin marketplace add anthropics/financial-services
claude plugin install claude-for-msft-365-install@claude-for-financial-services
```

**2. Run the wizard.** Inside the session, enter `/claude-for-msft-365-install:setup`.

**3. Let it check for an earlier run.** The command keeps a log at `~/Desktop/claude-for-msft-365-install-setup.md`. It instructs Claude to read that file before anything else if it exists, so that an interrupted setup resumes and finished steps are skipped. Each run gets a fresh `## Run — <timestamp>` section, where every command and its captured output, such as IDs and URLs, is appended.

**4. Confirm Node.js is present.** Steps 4 and 6 of the wizard shell out to `node` and `npx`, so Claude is told to check:

```bash
node --version
```

If Node is missing, Claude is instructed to ask you before installing it, since it is your machine. With your agreement it uses your package manager, for example `brew install node` on a Mac or `winget install OpenJS.NodeJS` on Windows. If you say no, the setup stops there.

**5. Paste values as ordinary messages.** When the wizard needs an ID, URL or secret from a console, it has Claude ask you to paste it and then read it from your next message. The command tells Claude not to use AskUserQuestion for this, because that tool is a choice picker and you are holding a string. AskUserQuestion is reserved for real branch points, such as gateway versus Vertex or per-user versus org-wide.